**I'd like our provisioning script to look up our Claude API rate limits and give each new workspace its own. Possible, or is it Console-only?**

You can do it in code. The Rate Limits API is the programmatic route, and it covers both jobs: reading your limits and setting workspace limits.

For a manual check, the Rate limits page of the Claude Console at `platform.claude.com/spending/rate-limits` shows your organization's tier and current limits. It's worth reading your actual values from one of these two places before hardcoding the standard tier numbers, because new organizations may start in the Evaluation tier with lower limits. Models grouped under the same limits, such as Claude Sonnet 5.6 and Sonnet 5.5, also share any workspace rate limit you set.